**Q: I've seen a field called `execution_identity` mentioned for agents. Which release of the TypeScript Foundry SDK brought it in, and what does it belong to?**

The `execution_identity` field belongs to agents in Managed Agents. Anthropic's Foundry SDK for TypeScript added it in version 0.6.0, released on 2026-10-14, as an API feature. A project pinned to 0.5.0 (2026-09-28) or older is running a version from before the addition, so it needs 0.6.0 or later to pick up `execution_identity` on Managed Agents agents. Before upgrading, note that 0.6.0 also added native OpenTelemetry tracing, so an app with a global tracer provider registered will see the SDK create spans after the upgrade unless tracing is disabled.